Listing, adding, reading, changing and removing devices in Zoom Phone takes five operations spread over two paths, according to the endpoint inventory in the Zoom plugin of Anthropic's knowledge-work-plugins repository. Listing and adding share the collection path, while the other three act on one device identified by `deviceId`. The Zoom Phone API names them with the operation IDs shown here.

```
GET    /phone/devices              listPhoneDevices
POST   /phone/devices              addPhoneDevice
GET    /phone/devices/{deviceId}   getADevice
PATCH  /phone/devices/{deviceId}   updateADevice
DELETE /phone/devices/{deviceId}   deleteADevice
```